A platform engineer is cleaning out old alerts in Datadog after a service was retired, and she suspects that other things in the account may still depend on some of them. The alerts are Datadog monitors, and each is removed with `DELETE /api/v1/monitor/{id}`.

The datadog-api skill's reference in Anthropic's claude-tag-plugins repository adds a step for her case. If a monitor might be referenced by SLOs or by composites (`composite` is one of the monitor types), the reference says to check this endpoint first:

```
/api/v1/monitor/can_delete?monitor_ids=1,2
```

The `monitor_ids` parameter takes IDs separated by commas, as `1,2` shows, so she can put in the IDs of several monitors that she plans to remove. She runs that check before sending any `DELETE` request for monitors that may be referenced elsewhere.